**Q: We're about to run a long dependency list through `/ip-legal:oss-review`, and I'm dreading a wall of text. Is there any summarized view?**

The oss-review skill, in the ip-legal plugin of Anthropic's claude-for-legal repository, tells Claude to offer a dashboard when a scan surfaces more than about 10 packages, or any time the user asks. The offer follows `## Outputs → Dashboard offer for data-heavy outputs` in the plugin's CLAUDE.md and is shaped to what is useful for a license review. It covers three things: counts by license family (permissive, weak copyleft, strong copyleft, AGPL, proprietary and unknown), the risk distribution, and a table of findings with severity and package version. For a smaller scan, you can still ask for it.